"View your meetings" is the wording suggested for describing the `meeting:read` OAuth scope to users of a Zoom Marketplace app. For `meeting:write` the suggested text is "Create and update meetings on your behalf", and for `recording:read` it is "Access your meeting recordings". These three examples illustrate a rule that each scope, meaning each permission an app asks for, gets a clear description in the Marketplace. The rule and the wording appear in the Marketplace Publishing & ISV Guide of the partner-built Zoom plugin, which Anthropic's knowledge-work-plugins repository contains.